Claude Motion, the beta animation feature on Claude's Team and Enterprise plans, does not rely on a video generation model. As a result, it doesn't produce realistic footage, and it doesn't create realistic people. Its animations are code that moves text, charts, shapes, and images, which suits things like animated charts, explainers, and product walkthroughs.